Anyone who forgets a key combination while working with Claude Code in the Claude Desktop app can call up the full set of Code tab shortcuts from the keyboard. On a Mac, hold Cmd and press the slash key. On a Windows PC, hold Ctrl and press slash instead. These two combinations, written Cmd+/ and Ctrl+/, trigger the action named "Show keyboard shortcuts."